**Zoom Video SDK for Web: which events keep a participant list current?**

Three events make up the Participant category. `user-added` fires when a new participant joins, `user-removed` fires when a participant leaves, and `user-updated` fires when a participant's properties change. The event-handling guide in the partner-built Zoom plugin, from Anthropic's knowledge-work-plugins repository, gives name, mute status and video status as examples of such updates. In its sample handlers the payload is an array of participants, so the code loops over it.

```javascript
client.on('user-added', (payload) => {
  payload.forEach(user => {
    console.log('Joined:', user.displayName, 'ID:', user.userId);
  });
});
```